**I diffed our stored history twice and nothing changed, yet Claude lost its earlier reasoning with `model_binding_mismatch`. Which edit did I miss?**

You missed no edit. Under preserved thinking, each `thinking` block's `signature` records the model that produced it. On replay, the Claude API first runs a model check (can the current model read this block?) and only then the prefix check (is the earlier conversation unchanged?).

`model_binding_mismatch` comes from the model check. The conversation reached a model that cannot read the earlier thinking, as happens with a downgrade, a cheaper-model route or a fallback. That is why it arrives with no `pattern` and no header. Log it as reasoning lost by routing, and examine your model selection instead of your message store.